While debugging a crossword-building agent, a puzzle publisher's developer wants a quick command-line dump of everything that has happened in the run so far, without keeping a live connection.

Claude Managed Agents lets PHP code list a session's events. The call `$client->beta->sessions->events->list($session->id)->pagingEachItem()` yields them one item at a time, so a plain `foreach` is enough to print each event's type and ID:

```php
foreach ($client->beta->sessions->events->list($session->id)->pagingEachItem() as $event) {
    echo "{$event->type}: {$event->id}\n";
}
```

Run whenever a look is needed, this is polling. The very same call has a second job: when the publisher's main app reconnects to the session's live event stream, it loads the history this way, because a stream delivers only events that occur after it opens.